`usage.speed` in a Claude API response tells a cost calculation whether standard prices apply. A value of `"fast"` means the request is priced at fast mode rates; fast mode is requested with `speed: "fast"` on Claude Fable 5.2 or Claude Opus 5.5. A second rate change concerns Claude Haiku 5.5: under long context pricing, each request uses the rates for its own prompt length, and cache reads and cache writes count toward that length.